**Placement of `citations`, `title` and `context` in a `document` block (Python)**

`citations`, `title` and `context` are siblings of `source` in a custom content `document` block for the Claude API. They are written at the top level of the block, not nested inside `source` or inside the individual text chunks. The `citations` field switches the feature on, `title` names the document, and `context` carries text that is not cited from.

```python
{
    "type": "document",
    "source": {
        "type": "content",
        "content": [{"type": "text", "text": "First chunk"}],
    },
    "title": "Document Title",
    "context": "Context about the document that will not be cited from",
    "citations": {"enabled": True},
}
```